**Generated code that ignores the design**

Priya leads front-end work at a small travel startup. The code her AI assistant writes runs, but it looks little like the screens her designer drew, because the assistant has never seen those screens.

The Figma connector in the Claude marketplace addresses this gap. The connector is the Figma MCP server, and its listing describes it as a way to "generate diagrams and better code from Figma context." According to the listing, the server pulls in Figma context so that the generated code is high quality and aligns with both the user's codebase and the design intent.

To get started, Priya opens the Figma connector page in the Claude marketplace and chooses Add to Claude. Her code requests can then draw on the designer's Figma work, which supplies the context that a text description of each screen leaves out.